For Shopify, the month-end-prep skill in Anthropic's Small Business plugin pulls three things separately: orders (gross, by date), payouts (net, by settlement date), and fees and refunds (the difference between the two). It then reconciles payout to bank and orders to revenue. These are two different reconciliations, and conflating them produces a phantom discrepancy every month. The skill's sample result reads:

```
Shopify: USD 38,400 in orders, USD 36,910 paid out, USD 1,490 in fees and refunds.
Payouts tie to the bank. Fees are coded to merchant fees.
```